Admin API authentication on Claude Platform works with any of three credentials: a Console Admin API key, an access token carrying the `org:admin` scope, or a personal key or service account key scoped to the organization. The three are not interchangeable everywhere. Service-account, federation-issuer and federation-rule endpoints take only the `org:admin` access token. In a Claude Console organization, sensitive actions, such as inviting a member, are by default restricted to that token as well.